Leadership has decided not to fix one shortfall against a new AI regulation, and the privacy counsel writing up the review wonders whether to leave it out of the document.

The reg-gap-analysis skill, in the AI Governance plugin of Anthropic's claude-for-legal repository, keeps it in. Its remediation plan has a section titled "Accepted gaps (risk accepted, not fixing)", and each entry there must include a documented rationale and who accepted the risk. The skill gives its reasoning directly: "Documenting accepted risk is better governance than leaving it unaddressed silently."

The plan also records the good news. Its "Already compliant" section lists every requirement where the gap was rated None, meaning nothing is missing between what the regulation says and what the company currently does. The skill describes that list as useful context for the legal or executive summary of where the company actually stands.